A Rust program that acts as an MCP (Model Context Protocol) client needs a way to talk to a server, and one option is a child-process transport over stdio, meaning standard input and output. That transport ships with the Rust MCP SDK, so the developer does not have to write it. The SDK is maintained in the modelcontextprotocol/rust-sdk repository, and the crate name to add to `Cargo.toml` is `rmcp`, which the 2026-07-28 client tutorial declares at version `"3.4"`.